Jun, an internal tools developer, gets a puzzling report: Claude in the finance team's Slack channel starts sessions on a model that his script never chose. He needs to learn where that value came from.

A Claude Tag channel also receives settings from its workspace and from the **Slack** page in Claude Tag settings. The Claude Tag API (beta, Claude Enterprise plan) shows the combined result when a GET request adds `include_inherited=true`. Here `CHANNEL_ID` is the channel's `slch_` ID:

```bash
curl \
  "https://api.anthropic.com/v1/organizations/claude_tag/slack_channels/$CHANNEL_ID?include_inherited=true" \
  -H "x-api-key: $ANTHROPIC_API_KEY" \
  -H "anthropic-version: 2026-10-21" \
  -H "anthropic-beta: experimental-claude-tag-2026-10-21"
```

Two fields in the response answer his question. The `settings` field lists the values that apply to the channel, and the `sources` field shows the origin of each one. Jun checks `sources` to see where the `model` value was set.